Where does the output of a postponed web search land, and how do you match it to its call? In the Claude Messages API, a server tool can wait while your code runs client tools from the same parallel group. After you return the `tool_result` blocks, the following response opens its `content` with the server tool's result, provided Claude made that call directly. A call with `id` `srvtoolu_01HxbWnMRmbWyMfUtJKC45rA` is answered by the `web_search_tool_result` block that holds the same value in the field named `tool_use_id`.